**Changing one setting on a Zoom Phone common area**

To add, change or remove an individual setting on a Zoom Phone common area, a client names the setting type in the URL:

```
/phone/common_areas/{commonAreaId}/settings/{settingType}
```

Adding uses POST and is called `AddCommonAreaSetting`, changing uses PATCH and is called `UpdateCommonAreaSetting`, and removing uses DELETE and is called `deleteCommonAreaSetting`. Reading takes no setting type: GET `/phone/common_areas/{commonAreaId}/settings` returns the area's settings, and the Zoom Phone API identifies that request as `getCommonAreaSettings`.